A part-time bookkeeper for a bicycle shop has a long list of month-end lines to review. She needs to tell at a glance which ones match, which the owner set aside, and which still have a problem.

The HTML artifact from the close-month skill in Anthropic's Small Business plugin marks this row by row. The artifact is a single page showing the merged month-end close. On it, the reconciliation and the flagged items form a table. Amounts use tabular-nums, so digits line up in the column, and every row has a status pill, a small label showing its state. There are three statuses: good means reconciled, warn means skipped, and critical means unresolved. A missing receipt that the shop owner explicitly skipped shows as warn, an item nobody has resolved shows as critical, and a matched settlement shows as good.